To read how Claude is wired into Apple's Foundation Models framework, to try a runnable example, or to check the issue tracker, a Swift developer needs only one location. All three are kept at https://github.com/anthropics/ClaudeForFoundationModels. That address is the GitHub repository named `ClaudeForFoundationModels`, which contains the code of the Claude for Foundation Models package, currently in beta.